During code review at a meal-kit subscription company, a reviewer flags one odd module. Everything else reaches Claude through the SDK, but the monthly spending summary shells out to `curl`. "Replace this with the SDK method," the comment says.

No such method exists. The module calls `usage_report` and `cost_report`, the endpoints of Claude Platform's Usage & Cost Reports, and these are curl-only because the SDKs do not include them. The `curl` call is therefore the expected approach for these two endpoints.

The reviewer has a better point to raise: the reports are marked legacy. The page at `https://platform.claude.com/docs/en/manage-claude/usage-cost-api.md` describes them and says which platforms offer them. A migration table from the legacy reports appears with the Usage and Cost Analytics API, at `https://platform.claude.com/docs/en/manage-claude/usage-cost-analytics-api.md`.